**Q: When did agent view first appear in Claude Code, and is it a finished feature?**

Agent view was introduced in Claude Code v2.1.139 as a research preview. It is still in research preview, so the interface and keyboard shortcuts may change as it evolves.

You open it from your shell:

```bash
claude agents
```

The screen lists your background sessions, showing what's running, what needs your input, and what's done. Each background session is a full Claude Code conversation that keeps running without a terminal attached, so you can dispatch a task, close agent view, and come back to it later.